Superior output quality, comprehension, consistency and reliability were the grounds on which one code intelligence company picked an AI model to process feedback from its diverse user base. These reasons are reported by Anthropic in a Claude Enterprise case study that mentions Claude 3.5 Sonnet and no other version. The company was Sourcegraph, and the model it chose for its community feedback work was Claude.